Copying token-decoding code from a session wrapper script into a clone script on a Claude Code self-hosted runner leaves you with a line that doesn't work:

```bash
"$CLAUDE_RUNNER_CLAUDE_BIN" self-hosted-runner decode-token
```

The command depends on a variable that points to the runner's own binary. Wrapper scripts use it, but the `checkout` lifecycle hook, which runs in place of the built-in clone and fetch, doesn't receive it. The unset variable is `CLAUDE_RUNNER_CLAUDE_BIN`. Self-hosted environments are available as a public beta on Team and Enterprise plans.